**Making sure the stop script can still connect**

An on-call script that interrupts Claude Managed Agents (beta) sessions is useless if its request is rejected, and the session runs on. Comparable trouble affects the server that returns tool results or approvals, whose absence leaves waiting sessions paused. It also affects self-hosted sandbox workers and their launched sandboxes, where sessions can sit in the queue or cease to progress. In each case the cause is an address missing from the organization's IP allowlist, a beta feature that supports Managed Agents on the first-party Claude API only.